Adding a new tag in Google Tag Manager involves several linked parts: an event that the site must push, a trigger, data layer variables, the tag with its settings and consent requirement, and a preview mode test. Planning these end to end is the purpose of one skill in PaidSync's Claude marketplace plugin, Google Tag Manager Skills by PaidSync.ai, and that skill is gtm-tag-build.